**Q: I'm new to this project and noticed that Bufo has a lot of idle animations in claude-desktop-buddy. Why would one state need so many?**

They exist to give the home screen variety. In the bufo character pack for the ESP32 desk pet in Anthropic's claude-desktop-buddy repository, the idle state has nine variants. With nine to draw on, the device's home screen rotates through different blinks and glances from the frog instead of looping one clip. Idle is one of the pet's seven states, and the pack as a whole contains fifteen GIFs along with a manifest that maps them to those states.